When the shopping agent from Anthropic's commerce-agents repository, running on Managed Agents, has a write waiting to be confirmed, the host app is expected to display its UI and send back a `user.tool_confirmation`. The app recognizes this state from a `session.status_idle` event carrying `stop_reason: requires_action`. Ordinary assistant text needs simpler handling, since it is just displayed as chat, and it reaches the app as `agent.message`.